Giving a Slack channel its own @Claude overlay (a channel agent scope) does not swap the whole parent configuration for a new one. Some settings are joined to the parent's by concatenation, some are merged as a union, some take the first non-empty value found going from channel to workspace to org, and one, memory, is not passed down at all. The `config-guide` skill in Anthropic's claude-tag-troubleshoot plugin describes this behavior as per-field inheritance, in contrast to all-or-nothing.